SEP-1319, titled "Decouple Request Payload from RPC Methods Definition", is a Standards Track proposal for the Model Context Protocol (MCP). It was created on 2025-08-08 and has reached Final status. The proposal moves request payloads out of RPC method definitions and into standalone, named schemas, and it does this as a non-breaking change for existing MCP implementations. Compliant clients and servers need no changes because of it. As a Final proposal, SEP-1319 is kept as a historical record of the accepted design, so later protocol changes are not reflected in it.